**`upcoming_runs_at` lists a deployment's next fire times**

`upcoming_runs_at` is nested under `schedule` in the response to CreateDeployment, the call that sets up scheduled sessions in Claude Managed Agents (beta, header `managed-agents-2026-04-01`). It reports the next times at which the deployment will fire a session. Its full path in the response is `schedule.upcoming_runs_at`. Two more fields come back in the same response: `status` and `paused_reason`.